The plan returned in `ExitPlanMode`'s result can no longer be swapped out by one kind of user-defined hook when Claude Code runs a cloud scheduled task. This has been the case since version 2.1.323, and it covers hooks taken from the user's own settings. The hook type that previously could substitute the plan, and now cannot in these tasks, is `PostToolUse`.